Keeping the API key in one place, instead of typing it into every command, is how Anthropic's cURL examples for the Claude API handle credentials. Every request has a header line, `-H "x-api-key: $ANTHROPIC_API_KEY"`, in which the shell substitutes the stored key. The value comes from an environment variable that is set beforehand, and setting it is the only preparation that those examples call for. That variable is `ANTHROPIC_API_KEY`:

```bash
export ANTHROPIC_API_KEY="your-api-key"
```